In August 2025, a sales representative tired of filling in routine web forms by hand wanted to try the early version of Anthropic's browser assistant and needed to know how to get in. That early version was the Claude in Chrome research preview, an extension that let Claude click buttons and fill forms in Chrome at a user's instruction. Anthropic laid out the steps at the time. A person first joined the waitlist at claude.ai/chrome. Once granted access, the user installed the extension from the Chrome Web Store and authenticated with their Claude credentials. The waitlist existed because Anthropic was starting with controlled testing among 1,000 Max plan users, a group that included what are now the Max and Ultra plans. Claude in Chrome has since become generally available.